JSON outputs deliver their result in the response's text content block. That location is the same for a Claude API request sent with cURL and for one sent with the `ant` CLI, both of which carry the schema in `output_config.format`. A response might fail to match the schema in rare cases. On models later than Claude 5.5, a stop reason can tell the developer when this has happened.